**Q: Databricks SQL: how do I round a date down to its month, and pull out the year or weekday?**

The `sql-queries` skill in Anthropic's data plugin lists two ways to truncate a date to a period in Databricks SQL. `DATE_TRUNC` takes the period first, as in `DATE_TRUNC('MONTH', created_at)`, while `TRUNC` takes the column first and the format second, as in `TRUNC(date_column, 'MM')`. To extract individual parts of a date, the skill uses a dedicated function per part: `YEAR`, `MONTH` and `DAYOFWEEK`, each called on the date column.

```sql
-- Truncate to period
DATE_TRUNC('MONTH', created_at)
TRUNC(date_column, 'MM')

-- Extract parts
YEAR(created_at), MONTH(created_at)
DAYOFWEEK(created_at)
```